A travel-booking agent gains a hotel search at turn twelve and loses its flight search at turn twenty. Rewriting the request's `tools` array for those changes is unnecessary on the Claude API. The agent can resend the original array untouched each time and record both changes as `role: "system"` messages added at the end of the history, one message per change. Earlier reasoning survives because preserved thinking, which checks replayed `thinking` blocks against the conversation that preceded them, finds nothing displaced. The beta that permits this append-only form is `inline-tools-2026-09-15`, known as tool changes by value.